One handler per language is enough to receive every error event from a Claude API stream, because each SDK delivers these in-stream errors as a single type, whatever the cause. A team that streams from several languages needs these names:

- TypeScript: `APIError`
- Java: `SseException`
- C#: `AnthropicSseException`
- PHP: `APIStatusException`
- Go: `*anthropic.Error`
- Rust: `StreamError::Event`

The Python SDK's equivalent is `APIStatusError`.